The Zoom plugin's SDK Upgrade Workflow, part of the anthropics/knowledge-work-plugins repository, requires four inputs:

1. Product and platform, for example `Meeting SDK Android`, `Video SDK iOS` or `Contact Center Web`.
2. The current version in production, for example `6.3.1` or `2.1.0`.
3. The target version, usually the latest stable release from the changelog.
4. The critical features in use, for example custom UI, raw data, recording, chat, live transcription or token flow.